`invalid_client` and `invalid_grant` are `answer` values that can appear in a session's deployment log when a self-hosted Claude Managed Agents deployment uses Keycloak as the authorization server for its workload authorization grants. If a call that must work gets either value, the clocks are a possible cause. The time on Keycloak and the time on the deployment's servers have to differ by less than 30 seconds.